Code that Claude wrote for a school-bus routing planner calls the district's address lookup while it runs. The developer answers the first lookup, expects the script's final output, and receives another lookup request.

That is normal with programmatic tool calling on the Claude API, where code in the `code_execution` tool invokes client tools (tools the developer's code runs) and pauses for their answers. The `code_execution` block's own result block arrives only once the code completes, which can take more than one round of tool results.

Each round's follow-up user message is the same as for a deferred server tool: only `tool_result` blocks, one for each `tool_use` block in that response. Programmatic tool calling adds one requirement, which is to pass back the `id` from the response's `container` field. The planner repeats this until the `code_execution` result block appears.